A `diagnostics` value of `null` on a Claude Messages API response, seen with a high `usage.cache_read_input_tokens`, means that the prompt cache hit. This reading belongs to cache diagnostics, the feature that compares a request against an earlier one, and it holds on turns that passed a real response `id` as `previous_message_id`. The `null` says nothing diverged before the last cache breakpoint, and the large token count says the cached prefix was read.